**I put research and production in different workspaces of the same Google Cloud project on Claude Models on Google Cloud (Anthropic managed). That stops researchers from touching production resources, right?**

It doesn't. On Claude Models on Google Cloud (Anthropic managed), workspaces in one project keep resources apart, but they don't limit who can read, use or manage those resources. Identity and access management (IAM) roles are granted on the Google Cloud project, so a researcher's role applies to the production workspace as well as the research one.

When people or services must not reach certain resources, keep those resources in a separate Google Cloud project. For your setup, that means production gets its own project. Each project has its own Anthropic organization, so repeat the account setup there, starting from step 2 (enabling the services).